A study app highlights the passage behind each answer, and its highlights keep running one character too far. For PDFs, it also labels a passage with one page more than it should.

Both bugs come from treating range ends as inclusive. In the Claude API's citations feature, which returns the location of the passage supporting a claim, every range has an exclusive end. The starting number depends on the document type:

- Plain text uses character indices counted from 0.
- PDFs use page numbers counted from 1.
- Custom content documents, whose blocks you supply yourself, use block indices counted from 0 into the document's `content` list.

A page range from 3 to 4 thus covers page 3 alone, and a block range from 0 to 2 covers the first two blocks. Python slicing matches the character rule:

```python
text = "The grass is green. The sky is blue."
print(text[20:36])  # The sky is blue.
```